**Q: Any actual research showing that LLMs miss things in the middle of a long prompt? Numbers, please.**

Yes. In 2023, researchers at Stanford tested what happens when a key fact is placed at different positions within a long context window, the text a language model takes in at once. Accuracy was highest when the fact appeared at the very beginning or the very end. When the fact was buried in the middle, accuracy dropped by more than 30%. The result matches the U-shaped curve seen in human memory for lists, where the first and last items are recalled best. For prompting Claude, the practical lesson is to place critical information at the start or end of a long context.